**Q: Our remote MCP server has a short vanity URL that redirects to the real host. Claude Desktop on 3P follows redirects like a browser does, right?**

It does not, apart from one narrow case. For an `http` or `sse` entry in `managedMcpServers`, the required `url` field is the HTTPS endpoint of the remote MCP server, and it must be the final address. The app follows a redirect only when the redirect adds or drops a slash at the end of the URL. A hop from a vanity name to a different host does not qualify.

Find the address where the redirect lands and enter that one:

```json
{
  "name": "internal-tools",
  "transport": "http",
  "url": "https://mcp.example.com/mcp"
}
```